**Q: As a non-lawyer, at what points will the product-legal plugin stop me, and what happens when it does?**

According to the cold-start-interview skill of the product-legal plugin in Anthropic's anthropics/claude-for-legal repository, users who select a non-lawyer role get a pause before steps that have legal consequences. The skill names three such steps: clearing a launch, publishing a marketing claim, and approving a claim for external use. At the pause, the plugin asks whether you have reviewed the matter with an attorney. It also puts together a short brief so that the conversation with the attorney is fast. This applies to both non-lawyer roles offered at setup, whether or not you have regular attorney access.